One member of a deal team works in Excel, while a colleague at another company she supports uses Google Sheets. Before running a batch contract review she wants to know which files she will actually receive.

The `tabular-review` skill, in the `corporate-legal` plugin of Anthropic's `anthropics/claude-for-legal` repository, delivers the main table as either an `.xlsx` file or Google Sheets, and it asks the user which one to produce. Three further outputs are always written regardless of that choice: a `.csv`, a `_sources.csv`, and a markdown version. The output carries a work-product header. She therefore makes one decision, Excel or Sheets, and gets the CSV files and the markdown in either case.